**The mounted repository set of a Claude Managed Agents session**

The mounted repository set is the group of GitHub repositories cloned into the sandbox of a Claude Managed Agents (beta) session. It is decided by the `github_repository` entries passed at session creation, and those repositories stay attached for the session's lifetime. While the session runs, a developer can list the repository resources and rotate their authorization tokens. A different set of repositories calls for a new session.